**Can another message go between Claude's tool call and its result?**

Inserting a message after Claude's tool-calling turn and ahead of the results is not allowed in the Claude API. The very next message following the assistant's `tool_use` blocks has to be the user message with the matching `tool_result` blocks. A slow tool handled asynchronously still needs an initial answer in that position. Only its late output, sent as a further `tool_result` for that call, appears in a message further down the conversation.